**A missing option in the mode selector**

Ravi joins a company on a Team plan and can't find the Claude Cowork setting he used on his personal account to let Claude proceed after an automated safety review. A connector tool he set to "Always allow" also keeps requesting approval. Both symptoms can come from organization settings. On Team and Enterprise plans, the admin controls whether "Automatically approve" (Auto mode) is available to the organization and whether new tasks start in it. When the admin turns it off, the mode doesn't appear in the mode selector. Separately, the organization may require per-task approval for write-capable connector tools, in which case "Always allow" preferences may not apply. Since his admin controls Auto mode's availability, that is the person Ravi should ask about it.